**Claude Code lessons inside a Claude API course**

Setting up Claude Code, seeing it in action and enhancing it with Model Context Protocol (MCP) servers each have a lesson on Claude Academy. They come late in the course "Building with the Claude API," after the MCP lessons and before the material on agents and workflows. The module that holds them is titled "Anthropic apps - Claude Code and computer use."